The 2026 State of AI Agents Report rests on a survey that Anthropic carried out in partnership with Material, a research firm. The survey reached over 500 technical leaders in the United States, drawn from companies of different sizes and from different industries. It had two aims: to understand how organizations were using AI agents at the time of the survey, and to learn where those organizations saw opportunity in 2026.